Where do a project's behavior rules stop? Lena, a graduate student in finance, asks this after reading a hostile comment on a pull request (a proposed code change) in anthropics/claude-for-financial-advisors, the GitHub repository for Anthropic's Claude for Financial Advisors plugin. A classmate tells her the rules probably cover only discussion threads.

The classmate is wrong. The repository's Code of Conduct applies to all project spaces, and it names issues, pull requests, discussions and any other communication channels associated with the project. The comment Lena saw is therefore within its reach. The scope also extends beyond those channels in one case: the Code of Conduct applies when an individual is representing the project in public spaces. Someone speaking on the project's behalf in public is bound by it just as a commenter on an issue is.